**Just the list, please: where can I run Claude with automatic clearing of old tool results and thinking?**

That feature is called context editing, and seven platforms offer it:

- Claude API
- Claude Platform on AWS
- Amazon Bedrock
- Amazon Bedrock (bedrock-runtime)
- Claude Models on Google Cloud (Anthropic managed)
- Claude Models on Google Cloud (Google managed)
- Microsoft Foundry

All seven share the same terms. The feature is offered through the Messages API, it covers all models, and its status is beta. Both Bedrock entries count, and so do both Google Cloud variants. Because it is a beta feature, context editing requires the beta header `context-management-2025-06-27`.